**Q: Looking at the assumption template in Anthropic's dcf-model skill, I read growth and margin as year-by-year inputs but WACC as one number per scenario. Am I reading it properly?**

Yes. In the template from the dcf-model skill (anthropics/financial-services repository), each Bear, Base and Bull block carries Revenue Growth (%) and EBIT Margin (%) for every year from FY1 through FY5. Terminal Growth and WACC, the weighted average cost of capital, each appear as a single value in the block. Below its merged title row, a block looks like this:

```csv
Assumption,FY1,FY2,FY3,FY4,FY5
Revenue Growth (%),X%,X%,X%,X%,X%
EBIT Margin (%),X%,X%,X%,X%,X%
Terminal Growth,X%,,,,
WACC,X%,,,,
```

All three scenarios repeat the same layout with their own values.